The contributor guide of a pet-adoption site has one instruction for running tests: bring up the containers. Its maintainer intends to pass that guide unchanged to an agent and expects the same result as on a laptop.

That expectation needs checking on Claude Managed Agents (beta). `docker` appears among the development tools in cloud sandboxes, for container management, but with limited availability. A workflow that hinges entirely on it is a risky basis for the agent's instructions.

A sturdier plan is to describe the tests in terms of what the sandbox installs directly. If the containers exist only to supply Node.js, PostgreSQL and Redis, the sandbox already has Node.js 22 and 24, PostgreSQL 16 and Redis 7, with both database servers stopped until started. These details apply to `cloud` environments; self-hosted sandboxes have whatever your worker provides.